**Q: I just went from 0.1.0 to 0.2.0 of the Anthropic Terraform provider. Now `terraform show` fails and `terraform state show` prints nothing. Do I have to migrate my state by hand?**

A: State needs no manual migration, because version 0.2.0 upgrades state from 0.1.0 by itself. What you see is expected: until the first `apply` or `apply -refresh-only` with 0.2.0, `terraform state show` shows nothing for a resource from 0.1.0, and `terraform show` fails.

Before running that apply, note that there is no way back to 0.1.0 after it. Keep a copy of the state file if you may need one.